**I assume I have to write my own loop to read the Kubernetes token, swap it for a Claude API token and renew it. Python on EKS. Correct?**

The Anthropic Python SDK does that work. With Workload Identity Federation, it gets the identity token from the projected file and handles both the exchange and the refresh. Wrap the file path in `IdentityTokenFile` and pass it to `WorkloadIdentityCredentials`. Here the Pod spec exposes the path, such as `/var/run/secrets/anthropic.com/token`, as `ANTHROPIC_IDENTITY_TOKEN_FILE`:

```python
import os

import anthropic
from anthropic import IdentityTokenFile, WorkloadIdentityCredentials

client = anthropic.Anthropic(
    credentials=WorkloadIdentityCredentials(
        identity_token_provider=IdentityTokenFile(
            os.environ["ANTHROPIC_IDENTITY_TOKEN_FILE"]
        ),
        federation_rule_id=os.environ["ANTHROPIC_FEDERATION_RULE_ID"],
        organization_id=os.environ["ANTHROPIC_ORGANIZATION_ID"],
        service_account_id=os.environ["ANTHROPIC_SERVICE_ACCOUNT_ID"],
        workspace_id=os.environ.get("ANTHROPIC_WORKSPACE_ID"),
    ),
)
```

The file must hold a token projected with the audience `https://api.anthropic.com`.